Oskar is adding a video panel to a property-viewing site, and his page stops without explanation when a buyer types the wrong passcode. He wants to catch that failure and show a plain message.

He is using Component View in the Zoom Meeting SDK for Web, where the join call is awaited. The error reference in the Zoom plugin, from Anthropic's knowledge-work-plugins repository, wraps it in try/catch:

```javascript
try {
  await client.join({
    // ... options
  });
} catch (error) {
  console.error('Join failed:', error);

  if (error.reason === 'WRONG_MEETING_PASSWORD') {
    alert('Incorrect password');
  }
}
```

In the caught object, `error.reason` contains the error code and `error.message` contains the description. The example compares `error.reason` with the string `'WRONG_MEETING_PASSWORD'`, whereas the Client View pattern switches on a numeric `err.errorCode` inside an `error` callback. Oskar keeps the string comparison for his alert.